**How to start sharing voice recordings from Claude for iOS or Android**

These steps apply to Free, Pro, Max, and Ultra plans. Sharing voice recordings with Anthropic is currently available only in Claude for iOS and Android, and it isn't offered on Team or Enterprise plans or to organizations with zero data retention (ZDR).

1. **Have a voice conversation.** After your first one, Claude shows a prompt asking whether to allow Anthropic to use your voice chat data.
2. **Answer the prompt.** Tap "Allow" to opt in. Tap "Not now" to leave sharing off.
3. **Watch for the sharing card.** After you opt in, a card sometimes appears at the end of a conversation. It asks whether to share that conversation's audio recording and voice chat data. "Allow" shares the recording, and "No thanks" deletes it.
4. **Pick a mode.** The first time you tap "Allow," choose between "Always allow," which shares eligible conversations automatically, and "Ask each time," which lets you keep deciding one conversation at a time.
5. **Change your choice later if you want.** Go to Settings > Privacy on Claude Mobile. There you can switch between "Ask each time" and "Always allow," or turn off **Allow us to use your voice data** to stop sharing new recordings. From inside voice mode, the settings button in the bottom left corner takes you to the same place.

Anthropic keeps only the audio you choose to share. A conversation that ends with no card has its recording deleted, unless you chose "Always allow." Under "Ask each time," the recording is held temporarily, usually for less than a day, until you decide, and it is deleted if you don't share it.